The Anthropic account team needs two pieces of information and two questions from you ahead of an Amazon Bedrock setup of zero data retention (ZDR) for end customers. Tell them the AWS accounts you intend to use and which of those serve Claude Fable. Ask whether your company can offer ZDR, and whether terms you accepted earlier cover it. For any account serving Claude Fable, hold off on opting in until they've replied.